Kwame suspects his team was woken more often this week than last, and that many alarms went unanswered, but he has only a feeling to go on. The Alerts and pages section of the `oncall-handoff` report template, in Anthropic's claude-tag-oncall plugin, opens with the numbers. It gives the count of pages, how many were high-urgency, and the number of distinct monitors, with pages and monitors compared against the previous window. It splits them into business hours and off-hours, meaning nights and weekends, judged by the team's workday in channel-local time. An intake figure follows: how many of the alerts got any human response, which can be an ack, a reply, or an action. The template describes the remainder as alerts that "fired into silence."